Aisha, a data analyst, notices that some of Claude Code's web lookups take longer than usual during a busy afternoon, and one ends in an error. She has been retyping the same request right away each time a lookup seems slow, thinking she has to retry it herself.

Claude Code already handles the first round of retries for its WebSearch tool, which queries Anthropic's web search backend. When a search request hits an overloaded API, Claude Code tries it again with backoff, meaning it waits between attempts. Only a call that still fails after those retries returns an error result. For Aisha, an error caused by overload means the automatic retries have been made and didn't succeed, while a search that is merely slow may be one that Claude Code is still retrying.